Bringing in a new AI vendor for a launch that contains an AI component calls for a look at the vendor agreement. Anthropic's claude-for-legal GitHub repository handles this by having Claude run `/ai-governance-legal:vendor-ai-review [vendor agreement]` whenever a new AI vendor is involved. The step appears among the AI governance handoffs of `launch-review`, the product-legal plugin's skill for reviewing a launch against a legal team's framework and risk calibration.